While porting a TypeScript agent app to Python, a data engineer named Elin converted every name to underscores out of habit. She wrote `allowed_tools` in the main options, then typed `disallowed_tools` and `mcp_servers` inside her helper agent's definition too.

The definition needs a different spelling. In the Python Claude Agent SDK, multi-word `AgentDefinition` fields such as `disallowedTools` and `mcpServers` stay in camelCase so that they match the wire format, and they don't follow Python's snake_case convention. `ClaudeAgentOptions`, by contrast, uses names like `allowed_tools`, so both styles can appear in a single call:

```python
from claude_agent_sdk import ClaudeAgentOptions, AgentDefinition

options = ClaudeAgentOptions(
    allowed_tools=["Read", "Grep", "Agent"],
    agents={
        "etl-reviewer": AgentDefinition(
            description="Reviews ETL scripts.",
            prompt="You review ETL scripts.",
            disallowedTools=["Bash"],
            mcpServers=["warehouse"],
        ),
    },
)
```